Orders at a wholesale bakery pass through an assistant with a home-made loop: spot Claude's request for a tool, forward it to the local inventory server, send the answer back, repeat. The developer has converted the server's tools and wonders where they should go so that the loop can be retired.

Model Context Protocol (MCP) tools converted by the Anthropic SDK's client-side MCP helpers are passed to the SDK's tool runner, which handles tool execution automatically. In Python, with an `AsyncAnthropic()` client, a connected `mcp_client` and `async_mcp_tool` imported from `anthropic.lib.tools.mcp`:

```python
tools_result = await mcp_client.list_tools()
runner = client.beta.messages.tool_runner(
    model="claude-opus-5-6",
    max_tokens=1024,
    messages=[{"role": "user", "content": "How much rye flour is left?"}],
    tools=[async_mcp_tool(tool, mcp_client) for tool in tools_result.tools],
)
final_message = await runner.until_done()
```

The runner sits under the beta messages namespace in these other SDKs too: `client.beta.messages.toolRunner()` in TypeScript, `client.beta().messages().toolRunner()` in Java, `$client->beta->messages->toolRunner()` in PHP, `client.Beta.Messages.ToolRunner()` in C#, and `client.Beta.Messages.NewToolRunner()` in Go.